A test suite may still be working in the background when the Claude API becomes overloaded for a short time. With only the SDK's default of 2 retries, the overload could stop the async tool loop, the program that calls the Messages API and tracks running tool calls. Letting the client retry a failed request more often guards against this. In Python the setting is `max_retries`, which Anthropic's example raises to 10.

```python
client = anthropic.Anthropic(max_retries=10)
```